A community-choir programme-notes generator reads an optional variable into the client "just in case": `ApiKey = Environment.GetEnvironmentVariable("MY_API_KEY")`. The variable is missing on the developer's machine. He expects the client to fall back on the profile he made with `ant auth login`, and it does not.

In the Anthropic C# SDK, any assignment to the `ApiKey` property of `AnthropicClient`, including null, stops the client from reading an `ant auth login` profile. To use the profile, he removes the assignment and writes `AnthropicClient client = new();`.

Setting `ApiKey` is for cases where a specific key must be injected, and the key is never hardcoded. Throwing on a missing variable keeps null from being assigned:

```csharp
using Anthropic;

AnthropicClient client = new() {
    ApiKey = Environment.GetEnvironmentVariable("MY_API_KEY") ?? throw new Exception("MY_API_KEY is not set")
};
```